**Q: Someone told me the Android Zoom skill ships with a quick checklist you can run through before shipping or when things break. Is that true, and what's it called?**

It's true, and the file is `RUNBOOK.md`. The `zoom-meeting-sdk-android` skill, part of the partner-built Zoom plugin in Anthropic's anthropics/knowledge-work-plugins repository, lists it under its Operations heading and describes it as a "5-minute preflight and debugging checklist." It serves Android integrations of the Zoom Meeting SDK. The runbook is separate from the skill's numbered reading list, where the troubleshooting file is `troubleshooting/common-issues.md`.